Anthropic's review applies to each application that arrives from a software vendor's link, where a company using Claude in the vendor's product asks for zero data retention or Enterprise Frontier Safeguards (EFS, in beta). The review can take several weeks. The application is meant for established organizations that Anthropic can verify from public records. One group avoids it: a company that Anthropic already approved links its organization, skips the application, and moves on to finish setup.